Teams that want to run Claude agents in cloud sandboxes can choose among three platforms: Claude Models on Google Cloud (Anthropic managed), Claude Platform on AWS, or the Claude API itself. Moving from one to another does not change the release stage, because all three offer the capability in beta. The API in question is Managed Agents, and its cloud environments define the sandbox that each agent session gets.